**What the nightly job should log as success**

A museum's audio-guide chatbot team runs a nightly job that submits finished reviews of flagged conversations to Anthropic. The job currently logs "sent" as soon as the request leaves, and the developer wants evidence that it arrived.

Each submission answers a Safety Case, Anthropic's notice about flagged messages, through the Safety Cases API (beta, part of the Compliance API). The evidence is in the HTTP reply. A 200 response returns the Safety Case in its closed state, with `status.reason.type` set to `responded`. That confirms that Anthropic has received the response.

The job can write its success line after seeing the 200 status and that value, storing the case ID beside them. If the reply never comes back, the job can send the same response again, which returns 200 and changes nothing.